Whenever a translator submits new strings, a language-learning app should start an agent that checks them against the codebase on GitHub. The Java engineer has an agent, an environment and a vault already provisioned and needs the single call that ties them to the repository.

That call is session creation in Claude Managed Agents, under the Java SDK's `client.beta()` namespace. A session is a run of an existing agent:

```java
var session = client.beta().sessions().create(SessionCreateParams.builder()
    .agent(agent.id())
    .environmentId(environment.id())
    .asyncTools(BetaManagedAgentsSessionAsyncToolsEnabledParams.builder().build())
    .addVaultId(vault.id())
    .addResource(BetaManagedAgentsGitHubRepositoryResourceParams.builder()
        .url("https://github.com/org/repo")
        .mountPath("/workspace/repo")
        .authorizationToken("ghp_your_github_token")
        .build())
    .build());
```

`.agent(...)` and `.environmentId(...)` reference objects by ID. `.addVaultId(...)` attaches the vault holding the GitHub MCP credential. `.addResource(...)` mounts the repository at `/workspace/repo` with its own token. Only this session call belongs in the per-submission handler. Agents are persistent, so `client.beta().agents().create` stays in setup and its ID is stored for reuse.